A wealth adviser is asked by a client why a company sold more this quarter yet seemed to keep less of each dollar. The question is about profitability, which Step 7 of the earnings-analysis skill's workflow covers under margin analysis. The skill is part of the earnings-reviewer plugin in Anthropic's financial-services repository.

The step looks at two margins. For gross margin it asks whether the figure went up or down, and why. It asks the same of operating margin. It then identifies the key drivers, listing four candidates: pricing, mix, costs and leverage. It closes with the outlook going forward, so the analysis says where margins may head as well as where they landed. A draft built this way gives the adviser a direction and a cause for each margin; the repository describes such output as analyst work product for review by a qualified professional.